Which type of Developer API key fits a Claude API project that is just beginning? Either a personal key, which acts as you, or a service account key, which acts as a service account that only an organization admin can select. The third type should stay out of new work. It is the legacy workspace key, and the Claude Console creates it when **Linked account** is set to **Not linked**.